Integrated apps, found under Settings in the Microsoft 365 Admin Center (https://admin.microsoft.com), is where organization admins deploy Claude for Outlook. From that page, search for "Claude for Outlook" in Microsoft AppSource and deploy the add-in either to the whole organization or to specific people. Finish by granting Microsoft Graph admin consent, which keeps users from being prompted individually.